**Q: Claude Tag keeps chiming in on our busy channel without being asked. I assumed there's one org-wide switch to make it mention-only. Where is it?**

No organization-wide or workspace-wide switch exists for this, because `How Claude participates` is a per-channel setting. It defaults to `Respond automatically`. On the channel's General tab in the Claude Tag admin console, choose `Only when @-mentioned`, and Claude Tag (Claude in Slack, on Team and Enterprise plans) will reply in that channel only when someone mentions it. You may not need an admin at all, since channel members can change the setting by asking Claude Tag in Slack. The exception is when `Channel member edits` is set to `Block`, in which case Claude Tag declines such requests.